**What value names the new key in S3 default encryption?**

*Short one. Enterprise Frontier Safeguards (beta), customer-owned Amazon S3 bucket, IAM roles built with our own tooling, moving to another KMS key.*

Use the key ARN. Set the bucket's default encryption to the new key and name that key by its ARN. The key also has to qualify: it must meet the same requirements for the bucket's key that apply when you create the bucket and its KMS key with your own tooling. This step comes after you delete the External Storage, give the roles access to the new key and update the key's policy. Once the default is set, register the bucket again and activate it.